# Worked Example: A Double Click and a Tab Close in the Claude Browser Toolset

This example reads two browser tool use blocks from the Claude Messages API. Each such block also has a `caller` field, a `ToolUseCaller` that shows whether the model invoked the call directly or a server tool did so on its behalf. It is omitted from the JSON here, and the `id` and `tab_id` values are illustrative.

**First block**

```json
{
  "type": "tool_use",
  "id": "call_1",
  "name": "double_click",
  "toolset_name": "browser",
  "input": {
    "target": { "type": "coordinate", "x": 320, "y": 180 },
    "modifiers": "ctrl+shift"
  }
}
```

This is a `BrowserDoubleClickToolUseBlock`. The `double_click` tool performs a double left-click, either at a viewport coordinate or on an element given by reference. Here the `target` is a `BrowserCoordinateTarget` located 320 pixels from the viewport's left edge and 180 pixels from its top edge. Those numbers use the same frame as a full-viewport screenshot, and neither may go below 0. The optional `modifiers` value holds the "ctrl+shift" chord for the duration of the action; "shift" and "cmd+alt" are other examples. No `tab_id` appears, so the click goes to the active tab.

**Second block**

```json
{
  "type": "tool_use",
  "id": "call_2",
  "name": "close_tab",
  "toolset_name": "browser",
  "input": { "tab_id": "tab_a" }
}
```

This one is a `BrowserCloseTabToolUseBlock`. Its input, `BrowserCloseTabInput`, has one field, the `tab_id` string naming the tab to close. In `double_click` the `tab_id` is optional, whereas in `close_tab` it is not marked optional.

Both blocks share `type: "tool_use"` and `toolset_name: "browser"`, and both ids satisfy the required pattern `^[a-zA-Z0-9_-]+$`.